**When Claude apps gateway can keep its `*.run.app` URL**

Some organizations already run a Private Service Connect endpoint for Google APIs, point `*.run.app` at it through a Cloud DNS private zone, and route on-premises traffic to it. With all three in place, `*.run.app` resolves privately, which the `/login` private-network check of Claude apps gateway requires. Such an organization can skip the load balancer, keep the Cloud Run address in `listen.public_url`, and use the topology of internal-only ingress with no load balancer.